**Q: Is `agent_toolset_20260401` all or nothing? I'd like the toolset but without the web tools.**

You can switch off individual tools. In a Claude Managed Agents (beta) agent definition, the toolset entry takes a `configs` list in which each item names a tool and sets `enabled`. This Python example keeps the agent toolset and disables web search and web fetch, which suits an agent such as a contract reviewer whose work doesn't involve the web:

```python
agent = client.beta.agents.create(
    name="Contract Reviewer",
    model="claude-opus-5-6",
    tools=[
        {
            "type": "agent_toolset_20260401",
            "configs": [
                {"name": "web_search", "enabled": False},
                {"name": "web_fetch", "enabled": False},
            ],
        },
    ],
)
```

The tool names to use are `web_search` and `web_fetch`, with one `configs` item for each tool that the agent doesn't need.